**What prompts a Bedrock session to start its sandbox**

If a Managed Agents session on Amazon Bedrock has no running sandbox, sending it events triggers an attempt to start the sandbox. The attempt is skipped when every event in the request is a `user.interrupt`; a request that mixes an interrupt with another event type still tries. The call with this behavior in the beta API is Send Events, `POST /anthropic/v1/sessions/{session_id}/events`.